A notification about a scheduled run's outcome often needs follow-up detail, such as the created session or the error message. In the Claude Managed Agents beta, that detail lives on the deployment run record (ID prefix `drun_`), which the Python SDK loads by ID:

```python
run = client.beta.deployment_runs.retrieve(run_id)
```

A handler for a `deployment_run.*` webhook event, which scheduled runs emit and manual runs do not, has no need to search the run list for `run_id`. The event already supplies it, under `data.deployment_run_id`.